# The Five Parts of a Claude Tag Bundle in the Anthropic Python SDK

The Anthropic Python SDK exposes Claude Tag bundles as a beta organization resource, `client.beta.organization.claude_tag.bundles`. Five sub-resources, also in beta, hang from it: `plugins`, `repositories`, `credentials`, `domains` and `targets`. Each belongs to one particular bundle, so every one of their endpoints begins with `/v1/organizations/claude_tag/bundles/{bundle_id}/`.

The five do not offer the same operations. They fall into three groups:

| Sub-resource | `create` | `retrieve` | `update` | `list` | `delete` |
|---|---|---|---|---|---|
| `plugins` | no | yes | yes | no | no |
| `repositories` | no | yes | yes | no | no |
| `credentials` | yes | yes | yes | yes | yes |
| `domains` | yes | yes | yes | yes | yes |
| `targets` | yes | yes | no | yes | yes |

**Addressed by bundle alone.** `plugins` and `repositories` have two methods each, `retrieve` and `update`. Both identify what they act on through `bundle_id`, and neither accepts an ID for an individual plugin or repository.

**Full collections.** `credentials` and `domains` have all five methods. A new credential comes from `credentials.create(bundle_id, **params)`, a POST to `/v1/organizations/claude_tag/bundles/{bundle_id}/credentials` that returns a `BetaClaudeTagBundleCredential`. A new domain comes from `domains.create(bundle_id, **params)`, a POST to `/v1/organizations/claude_tag/bundles/{bundle_id}/domains` that returns a `BetaClaudeTagBundleDomain`.

**A collection without updates.** `targets` has four methods: `create`, `retrieve`, `list` and `delete`. The missing one is `update`, which sets targets apart from credentials and domains, so code that edits a credential or a domain has no direct counterpart for a target.